IDs like "vlt_01ABC..." mean nothing to the two people who run an escape-room booking system, so their developer started a spreadsheet that maps each stored tool login to a game master's name. Claude Managed Agents (beta) already has a place for such labels. A vault, which holds credentials for MCP servers (external tool servers), accepts a human-readable `displayName`, and every credential inside the vault accepts its own `displayName` too. In the PHP SDK, a natural split is the person's name on the vault and the person plus the service on the credential:

```php
$vault = $client->beta->vaults->create(displayName: 'Alice');

$credential = $client->beta->vaults->credentials->create(
    vaultID: $vault->id,
    displayName: "Alice's Slack",
    auth: $auth, // mcp_oauth array for the Slack MCP server
);
```

The argument has the same camelCase spelling on both calls: `'Alice'` labels the container, and `"Alice's Slack"` labels one login stored in it.